**Q: I've written generator prompts before. Do the Cookbook's just ask for test values straight away, or is there a reasoning step first?**

There is a thinking step before any output. The Claude Cookbook notebook "Generate synthetic test data for your prompt template" (August 16, 2024) has two data-generation prompts, one for when example values are supplied and one for when they aren't, and they share a structure. Each opens by giving Claude context about the situation. Each then directs Claude to think carefully through the specs of every variable (a `{{placeholder}}` in your template) individually, and through your prompt template as a whole. The test cases come only after that analysis.